pypdf, pdfplumber and reportlab are the three Python libraries among which Anthropic's `pdf` skill (`skills/pdf/SKILL.md` in the anthropics/skills repository) divides its PDF work. pypdf handles basic operations: merging files, splitting them, extracting metadata and rotating pages. pdfplumber is used for text and table extraction. reportlab is the library for creating PDFs, whether a basic file or one with multiple pages.